Priya maintains a small web shop and has written a long Bash script that searches for keywords to decide whether Claude Code should go ahead with an action. The script keeps growing because the real question is a judgment call, and string matching handles it poorly.

A prompt-based hook fits this job. Hooks are handlers that Claude Code runs automatically at specific points in a session, and a hook with `type: "prompt"` does not run a Bash command at all. It works in three steps. Claude Code sends the hook input and Priya's prompt to a Claude model, by default the one it uses for background functionality. The model responds with structured JSON containing a decision. Claude Code then processes that decision automatically. Priya describes the check in words instead of shell code. Not every event accepts prompt hooks; `PreToolUse`, `PostToolUse` and `Stop` are among those that do.